**Planning next year's roadmap, and I'd like to avoid a surprise when a Claude model goes away. Do I have to open each model's overview one by one?**

There is one page for all of them. "Model deprecations", at https://platform.claude.com/docs/en/about-claude/model-deprecations, gives the lifecycle status and the retirement commitment of every Claude model on Claude Platform.

Claude Mythos 5.1 shows what those two items look like. Its status is "Active (verification required)", since only organizations verified through Anthropic's verification programs can use it. Its retirement commitment is "Not sooner than September 1, 2027", which sets the earliest possible retirement date. The model was released on September 1, 2026, and Claude Mythos 5.2 is the current Mythos model.